Decide at the start of a Claude API message thread whether refusals should be retried on another model, because the choice has to be the same for all of the thread's requests. If retries are on, don't count on the thread to keep a backup model's reply, since such turns aren't saved to it. A backup model might also be skipped by the API. The setting is `fallbacks`, part of the server-side fallback beta.